**Troubleshooting: I upgraded `anthropic`, but the new features are missing**

*Symptom.* You upgraded the Anthropic Python SDK (the `anthropic` package, used to call the Claude API) to the latest version. The features you were expecting from that release don't show up when your program runs.

*Likely cause.* The Python environment that runs your code is probably still using an older version of the package. The upgrade happened, but the running program is not loading the upgraded copy.

*Diagnosis.* Ask the running process which version it has. The package exposes this as `anthropic.__version__`:

```python
import anthropic

print(anthropic.__version__)
```

Put these lines in the program that shows the problem, or run them in the same environment. The printed value is the version in use at runtime, so compare it with the version you meant to install.

*If the number is older than expected.* The environment needs attention, and your calling code may be fine. Upgrade the package in the environment that actually runs the program, then print the version again to confirm.

*If what you're missing is API version `2026-10-21`.* An API version is the dated version of the Claude API that a request uses. Python SDK 2.0.0 is the first release that uses `2026-10-21`. When `anthropic.__version__` prints a number below 2.0.0, your requests aren't on that API version yet. No minor update of an older major line will change this, because the Python SDK moves to a new API version through a new major version.